**Console or code? Choosing how to work with a submitted Message Batch**

A Message Batch is a set of Messages requests that the Claude API's Message Batches API processes asynchronously. After submission, you can follow it in the Console or through API endpoints. The table lists the route for each task, with calls from the Python SDK.

| Task | Route |
| --- | --- |
| Look at a batch's state by hand | Console, at https://platform.claude.com/workspaces/default/messages/batches |
| Check a batch's state from a program | Retrieval endpoint `messages/batches/retrieve`, or `client.messages.batches.retrieve(batch_id)` |
| Enumerate the batches in a Workspace | List endpoint, or `client.messages.batches.list(limit=20)` |
| Download results | The batch's `results_url` property, or the Console if permitted |

Choose the Console for a manual look at progress. Downloading results there has a condition attached: your organization's permissions must allow it.

Choose the retrieval endpoint when software has to act on the batch's state.

Choose the list endpoint when you need every Message Batch in your Workspace. Its responses are paginated, yet a Python loop needs no paging logic, because the SDK fetches more pages as needed:

```python
import anthropic

client = anthropic.Anthropic()

for message_batch in client.messages.batches.list(limit=20):
    print(message_batch)
```

For the results themselves, prefer streaming to a single full download, since they can be large. The data is in `.jsonl` format, with one valid JSON object per line and one line per request. Each object has the request's `custom_id` label and a `result` with a `type`, and a `succeeded` result includes the full `message`. When writing a parser, note that results follow the API version of the request that created the batch.